After a Claude response pauses, it can be tempting to adjust the follow-up request before sending it with the token. Whether a given field may differ between the first request and the resuming one is not left to the application's choice. Resumable Messages, available in beta with the header `resumption-2026-10-08` on models including `claude-fable-5-2` and `claude-sonnet-5-5`, defines which request fields can change within a turn. Those field rules sit alongside its limits on token lifetime and size.